**New here. What are the basic calls for making an environment in Claude Managed Agents, finding it again later and changing it?**

Four operations on two paths cover that:

```http
POST /v1/environments                    (CreateEnvironment)
GET  /v1/environments                    (ListEnvironments)
GET  /v1/environments/{environment_id}   (GetEnvironment)
POST /v1/environments/{environment_id}   (UpdateEnvironment)
```

A `POST` to the collection path creates an environment, and a `GET` there lists environments. With an environment ID appended, `GET` returns that environment's details and `POST` updates it. The Python and TypeScript methods are `create`, `list`, `retrieve` and `update` under `client.beta.environments`, and the Go ones are `New`, `List`, `Get` and `Update` under `client.Beta.Environments`. Because Claude Managed Agents is in beta, requests need `anthropic-beta: managed-agents-2026-04-01`, which the SDK adds automatically.